A cluster that's neither Google Kubernetes Engine nor Amazon EKS can still run Claude Managed Agents (beta) sandboxes through the `cma-sandboxes` Helm chart. In the values file you declare it as `generic`, where a GKE cluster would say `gke` and an EKS cluster `eks`. The key that takes this value is `platform`. The install fails unless it appears together with the two `egress` settings shown here:

```yaml
platform: generic
egress:
  clusterCIDRs:
    - 203.0.113.10/32
  cmaServer:
    public: true
```